**Claude won't respond in Slack. Who do I bug, the Slack admin or the Claude admin?**

It depends on which symptom you see with Claude Tag, the feature that runs Claude in your Slack workspace. Type `@Claude` and watch the suggestion list.

- **No Claude entry with an APP badge:** the Claude app isn't installed in your workspace. Ask your Slack admin to install it.
- **The mention sends, but no reply arrives:** setup isn't finished for that channel. Ask your Claude organization admin to enable Claude Tag for it, and give them the channel name.

A missing app is therefore a request for the Slack admin, while an unanswered mention goes to the Claude organization admin.